**Tracer provider registration: the timing rule**

Tracer provider registration is the step that makes an OpenTelemetry `TracerProvider` globally available in a PHP process, and for the Anthropic PHP SDK it must happen before the first Claude API call that should be traced. The setup runs in three stages: construct the `TracerProvider`, register it through `Sdk::builder()` ending in `buildAndRegisterGlobal()`, and afterwards create the `Anthropic\Client`.

```php
$tracerProvider = new TracerProvider(
    new SimpleSpanProcessor((new ConsoleSpanExporterFactory())->create()),
);
Sdk::builder()
    ->setTracerProvider($tracerProvider)
    ->setPropagator(TraceContextPropagator::getInstance())
    ->buildAndRegisterGlobal();

$client = new Client();
```